**Q: Help! We rolled self-hosted Claude Managed Agents back to 0.16.x on Docker Compose and our sessions' `/workspace` files have vanished. Did the rollback wipe them?**

The session volumes that hold those files are still on disk. Releases 0.16.x and earlier don't mount session volumes, which has two effects:

- Files from before the rollback are missing from `/workspace`.
- Files created now last only until the sandbox stops.

You can copy the earlier files from the volumes. This recovery is possible only on Docker Compose, not on Kubernetes.

Be careful about timing if you plan to upgrade again. The upgrade deletes the volumes of sessions that were archived, deleted, or lost in a database restore, so copy those volumes beforehand.